**Q: Python tool runner with a payments tool. If the reviewer says no, I call `runner.append_messages(...)` with a declined result and the charge is skipped, yes?**

No. In the Python SDK, `runner.append_messages(message, tool_results)` does not stop the function; the tool still runs. What stops it is leaving the loop with `break`, but the call stays pending, so call `runner.close()` before you leave:

```python
runner.close()
break
```

This gate is specific to Python, and other SDK languages need different ones. When destructive operations on the Claude API need a person's approval, the better choice is the manual agentic loop, where you send requests and run tools yourself, rather than the tool runner (beta). There you check approval inline, before calling the function.